The Microsoft Docs plugin for Claude supplies three core tools for working with official Microsoft documentation. The first is a semantic search that runs across Microsoft's documentation library. The second fetches a full documentation page and converts it to markdown. The third is a dedicated search for code samples, and its results can be filtered by language.